Who opened a chat, when, and in which project? A developer building a timeline view for a film-production company wants each row to answer those questions about the staff's use of Claude.

An `Activity` record from the Compliance API Activity Feed (`GET /v1/compliance/activities`) carries those details:

```json
{
  "id": "activity_01DeFgHjKmNpQrStUvWxYzAb",
  "created_at": "2026-04-10T08:09:10Z",
  "organization_id": "org_01Wv6QeBcDfGhJkLmNpQrSt8",
  "organization_uuid": "abcdef01-2345-6789-abcd-ef0123456789",
  "actor": {
    "type": "user_actor",
    "email_address": "user@example.com",
    "user_id": "user_01TuVwXyZaBcDeFgH2JkLmN4",
    "ip_address": "192.0.2.34",
    "user_agent": "Mozilla/5.0..."
  },
  "type": "claude_chat_created",
  "claude_chat_id": "claude_chat_01CdEfGhJkMnPqRsTuVwXyZa",
  "claude_project_id": "claude_proj_01KGp4eZNug9ri4kE35RSppq"
}
```

The row's time comes from `created_at`, and its event name from the top-level `type`. The person is in the nested `actor` object, which has its own `type`; a `user_actor` includes `email_address`, `user_id`, `ip_address`, and `user_agent`. The organization appears as both `organization_id` and `organization_uuid`. The `claude_chat_id` and `claude_project_id` fields appear in this `claude_chat_created` example, so the view can show the chat and the project for that row.